A seat change invoice is what a Claude Team plan organization receives when an owner adds members or upgrades seats in the middle of a billing cycle. It is issued right away, and it charges only for the part of the cycle that remains, so the amount is less than the full seat price. The charge is not held over and added to the next renewal invoice. This applies to Team plans purchased directly on the web.